**I said no to the GPU when I connected my Mac to Claude Science with remote control. I figured reconnecting would ask me again, but it doesn't.**

Setup asks the GPU question a single time. To change your answer in either direction, press Ctrl+C in the terminal where you connected the Apple silicon Mac, then open a new terminal window and run:

```bash
rm ~/.claude/state/only-plugins/state/claude-science-mac-gpu.json
```

Connect again from that new window and answer the GPU question. Say yes if setup asks to restart Claude Science, which stops any running code. In a new chat, ask Claude whether its code can use the GPU. With the GPU on, code can leave the sandbox and do anything you can on that Mac.